API versions and SDK major versions are linked in the Anthropic Go SDK. Each request to the Claude API uses an API version, and this library's requests use the one that was current when the installed major version of the SDK was released. Moving to a new API version therefore means upgrading the SDK to a new major version. Version 2.0.0, for instance, is the first to use `2026-10-21`.